Suppose a wedding-venue booking tool drafts replies to couples' inquiries and wants every venue to cover the cost of its own drafts. The developer switches the first venue over and immediately receives a 400 with the code `user_profile_required`.

This is an error from linked billing, a Claude Platform beta on the Claude API that charges a request to a customer's own Claude organization. The request set `bill_to: "user_profile"` in `billing_policy`, which asks for a customer to pay, but it never said which customer. That information belongs in the `anthropic-user-profile-id` header, so the developer adds the header with the venue's user profile ID as its value.

One kind of request is exempt. If the tool sends a request with the venue's own access token, the header isn't needed.